# Troubleshooting: projects and history in Claude Desktop on Claude for Government

**Symptom: a user's project is missing on a second computer.**
This is expected. A project is stored in the application data directory on the user's own device, along with the instructions, links and folder references added to it. No service-side project store exists, and neither projects nor conversations sync between devices. To bring the data over, an administrator copies the folders that hold it with endpoint management tools. The copy replaces any Claude Desktop data already on the receiving device.

**Symptom: the Windows roaming profile does not carry the data.**
The application data directory lies outside the roaming profile, is fixed per user and cannot be moved.

**Symptom: a user cannot find an indexing step for project files.**
There is none. Files added to a project remain on the local disk and are not vectorized or indexed. Claude opens them from disk on demand with its file tools. What it reads goes through the Claude for Government service to the model endpoint in inference requests, which are not retained.

**Symptom: a preference from an earlier session shows up in a new one.**
The project's memory carries short notes between sessions, such as preferences and decisions.

**Symptom: old conversations remain after a move to another organization.**
History is kept per operating system account, not per organization or tenant. Signing in to a second tenant from the same OS account shows the same conversations and projects too. The `deploymentOrganizationUuid` key will not change this; it does not apply to Claude for Government and should stay out of the configuration profile.